A client remarried six years ago, and his advisor wonders whether the old retirement account still names the first wife. He also set up a family trust, and nobody is sure whether anything was ever moved into it.

Both worries fall in the top tier of the estate-and-tax-brief skill, part of Anthropic's Claude for Financial Advisors plugin. The skill defines a High flag in two ways. One is an unfunded trust that holds, or is meant to hold, a meaningful share of the estate. The other is a beneficiary conflict that would actively misdirect an asset, for example an ex-spouse still on file, or a minor named with no trust/UTMA wrapper. The skill ranks these as the most consequential because they fail silently. If the connected systems confirm either problem, the advisor finds it among the High flags, ahead of Medium and Low items.